A team that sends technicians out to jobs has to decide who goes where. One approach shows the technicians and today's jobs together on a single map, gives each job to the person with the fastest real drive time to it, and draws all the routes. The Claude marketplace listing for the Mapbox connector names this dispatch dashboard among the things users can build with Claude.